ONCALL.md in Anthropic's On-Call Kit states that Claude never changes an incident's state (`active`, `stale`, `mitigated` or `resolved`). The lifecycle rules in the file are ones Claude applies when deciding what to report. The policy also covers incidents whose home has disappeared: an archived or deleted incident channel or thread means resolved, regardless of what its frozen text says. The reason given is that "nobody works an incident in a place that no longer exists."